# Handover memo: the Admin API keys you are inheriting

To the new administrator of our Claude Enterprise (claude.ai) organization,

Our integrations call the Admin API, the endpoints under `https://api.anthropic.com/v1/organizations/`, with Enterprise Admin API keys that I created in claude.ai. This memo explains what happens to those keys as I move on.

**My departure switches nothing off.** The keys are the organization's property and are not attached to my account. Keys made in claude.ai have no expiry date. When you remove me, or when the identity provider deprovisions me, I lose my own access and the keys go on authenticating.

**My lower role changes nothing either.** I will hold a reduced role during my final two weeks. Every key stays active through that downgrade, with the same scopes it had on the day I created it.

**The secrets are still usable.** A key works for whoever has a copy of its secret, and I have handled these secrets. Please rotate them in this order:

1. Create a replacement for each key.
2. Switch every integration to its replacement.
3. Delete the old keys last, once nothing depends on them.

**You can delete keys on either of two pages:**

- The **Keys** section of the claude.ai API settings page, https://claude.ai/admin-settings/api-access. In the claude.ai menu, this page is **API** under **Organization settings**.
- The API keys page at https://admin.claude.com/api-keys.

Treat the handover as unfinished until step 3 is done for every key that carries my name in our records.